Charm Industrial's automated verification system, which uses Claude, reduced carbon credit verification time from 3-6 months to days, according to Anthropic's case study on the carbon removal company. Verification had been one of Charm's most pressing operational challenges. The case study says the shorter audit completion time enabled faster revenue recognition and improved cash flow.